`details.skill_name` identifies the conflicting skill when the Claude Enterprise Plugins API returns `skill_name_taken` with status `409`. The error applies to a plugin in the library marketplace that contains a skill with the same name as an organization skill. Two fixes exist: retry with an upload or a version that has no skill of that name, or remove the organization skill in claude.ai.